Legal and tax professionals who need to synthesize expert knowledge and give clients comprehensive advice are the users of an AI platform that runs on Claude. Anthropic described this customer deployment on June 23, 2025, in a spotlight within its announcement of the Citations feature. The company behind the platform is Thomson Reuters, and the platform's name is CoCounsel.